In Claude Managed Agents, the agent object is immutable per version. An agent is the persistent, reusable definition that holds a model, a system prompt and tools. When an update changes the agent, the platform leaves the existing version as it was and creates a new version carrying the change. In the Go SDK, where Managed Agents sits in the beta namespace `client.Beta`, such updates go through `client.Beta.Agents.Update`.